`max_content_tokens` (the cap on fetched text for `web_fetch`) and `user_location` (the approximate location for `web_search`) are not merged across agents in multiagent Claude Managed Agents sessions. Domain lists combine along the call path, but these two settings resolve to one value by precedence: the agent's own value, then its caller's, then the coordinator's. A roster entry written as `{"type": "self"}` follows the coordinator.